**The two server-provided tools behind async tools**

The script tool and the wait tool are what the server gives an agent in a Claude Managed Agents (beta) session with async tools: one starts the short scripts that make tool calls, and the other waits. Both tool definitions are counted in the input tokens of every model request. Script output adds a second token effect, since the agent can read each piece of output in a new model request.